**`streamHandlerExecutor`: one thread per open async stream**

`streamHandlerExecutor` is where the Anthropic Java SDK runs handlers for async streams, and each stream occupies one of its threads until the stream ends. This matters when configuring `completionExecutor`, the executor that starts async requests and processes their responses. Giving both settings the same bounded executor is a mistake: a few streams could claim every thread, leaving all other async Claude API calls on the client delayed.